**No memory directory in a sandbox served by the `ant` CLI worker**

Memory stores go unmounted when a self-hosted Claude Managed Agents (beta) environment is served by the `ant` CLI worker, and the C#, Java, PHP, Ruby and Rust SDKs offer no help either. On your own infrastructure, a store arrives as a downloaded copy at `/mnt/memory/<store-name>/` that is synced periodically, unlike the live FUSE mount that Anthropic provides at `/mnt/memory/<name>/` in `cloud` environments. The component that does the downloading and syncing is `EnvironmentWorker`, from the Python, TypeScript or Go SDK.